`on_failure` is a field of `HookMatcher`, the Python Agent SDK (`claude-agent-sdk`) dataclass that matches hook callbacks to events or tools. It accepts `"continue"` or `"block"` and defaults to `None`. With `on_failure="block"`, the action is blocked when one of the hook callbacks fails.

```python
on_failure: Literal["continue", "block"] | None = (
    None  # "block" blocks the action when a callback fails
)
```